Priya runs engineering at a small tutoring company. She wants a program on a Linux server that shows up in online lessons like any other attendee and keeps going when the network drops. She uses Claude and wonders whether any written guidance covers this.

It exists in the Zoom plugin, a partner-built Claude plugin in the GitHub repository anthropics/knowledge-work-plugins. The plugin helps plan, build and debug Zoom integrations. Under its meeting-sdk skill sits the Meeting SDK Bot (Linux) guide, at this path:

```text
partner-built/zoom-plugin/skills/meeting-sdk/linux/meeting-sdk-bot.md
```

The guide explains how to build resilient bots that join Zoom meetings as visible participants using the Zoom Meeting SDK. The resilience Priya needs comes from two parts of its design: retrying the join, and reconnecting after a mid-meeting disconnection.